Reviewing a pull request for a trivia-night question generator, a developer spots one new line that keeps inference in the United States. The app runs Claude Opus 4.6 on Claude Platform on AWS, and he wonders whether the line changes the bill.

It does. The line sets inference geography, which is priced by value for Claude 4.6 and later models:

- `inference_geo: "us"` applies a 1.1x pricing multiplier.
- `inference_geo: "global"` is the default and uses standard pricing.

Claude Opus 4.6 has a base input price of $5 per million tokens, which becomes $5.50 with `"us"`. A month of usage worth $200 at standard rates would come to $220. If the team has no reason for US-only inference, dropping the line restores the global default and standard pricing.